A ceramics manufacturer's security lead asks a developer three things about their new prompt gatekeeper: what it must send back, whether Claude sees a rejected message, and where rejections can be looked up later.

The gatekeeper is the AI security server for Inference hooks, which Claude Enterprise organizations use to approve governed requests before inference. Its reply is called a verdict and is a small JSON object. Approval looks like this:

```json
{"action": "allow"}
```

After an `allow`, inference proceeds as normal. After a `deny`, the request is rejected and never reaches the model; the verdict carries a user-facing reason in `deny_reason`, which the user reads in a blocked-by-policy message. The team needs no separate tally to know a denial happened, because each one is recorded in the organization's Activity Feed.